**Enable import** and **Enable export for import on another device** are the two Enterprise Admin Console switches that let users of Claude Desktop on third-party (3P) move their data to a new device with a zip file. They are on the **Capabilities** page under **Claude.ai data import**, and both are off by default. An administrator who wants them on for only some users applies a per-group permission policy.